SQL injection risks, exposure of personally identifiable information (PII) and privilege escalation risks are the problems targeted by the SQL security tool in the Opsera DevSecOps plugin. The Claude plugin marketplace listing adds that this tool offers AI-powered auto-fix suggestions. To check a codebase for SQL injection and PII exposure, a user runs:

```
/sql-security
```